**`sonnet[1m]` and `opus[1m]` in Claude Code**

`sonnet[1m]` and `opus[1m]` are Claude Code model aliases that request a 1 million token context window. `sonnet[1m]` does so when the `sonnet` alias resolves to Sonnet 4.6. `opus[1m]` gives Opus the 1 million token window for long sessions. Each becomes a no-op on newer models: `sonnet[1m]` changes nothing when `sonnet` resolves to Sonnet 5 or later, and `opus[1m]` changes nothing when `opus` resolves to Opus 4.7 or later, since those models have a native 1M window.